Token-generator packages exist per programming language, and they are how a developer creates a short-term API key for Claude Platform on AWS. The resulting key goes to the client as `api_key`, in place of SigV4 signing. A requested duration is only one of three limits on its life. The other two are the expiry of the underlying credential and a fixed 12-hour maximum. Whichever limit is shortest decides, so asking for more time cannot push the key beyond either of the others.